**What `mcp dev mcp_server.py` starts**

As the Claude Academy course "Building with the Claude API" describes it, `mcp dev mcp_server.py` starts a development server on port 6277 and gives a local URL. Opening that URL in a browser loads the dashboard of the MCP Inspector, the Python MCP SDK's tool for testing Model Context Protocol (MCP) servers.

```bash
mcp dev mcp_server.py
```

The course's pictures and video show version 1 of the inspector, whereas `mcp dev` now starts version 2.